**Rules and buttons with the Fibery plugin**

The Fibery plugin for Claude lets a user set up rules and buttons in Fibery, the modular work platform, by describing them in plain words. Its marketplace listing offers two examples. In the first, when a deal is won, the onboarding project is created. In the second, when a bug turns critical, it is assigned and given a due date. The listing presents this under the line "Let routine work run itself."